Printing what `claude-opus-5-6` says about a document uploaded to the Files API takes two final lines of Rust. Assume that `question` is a `MessageParam::user` message containing the document reference and the question. The Anthropic Rust SDK's example combines the model name, an array holding that message, and the value `16000` using `MessageCreateParams::new`. It then sends the request with `client.messages().create` and prints the response's `.text()`.

```rust
let params = MessageCreateParams::new("claude-opus-5-6", [question], 16000);
println!("{}", client.messages().create(params).await?.text());
```